A tool result with `is_error: true` is the default outcome of an exception inside a tool that the Claude SDK tool runner executes. The tool runner is the beta helper that automates the agentic loop. It catches the exception and passes the error back, so Claude can respond appropriately. The content of that result is the exception's message. In the Python SDK, the exception's type accompanies the message. The full stack trace is not included.